A graduate student analyzing biological data spends his week writing analysis scripts, thinking through what a result means for a cell, and reading charts in published papers. He wants one model that can help with all three. A customer quoted on Anthropic's Claude for Life Science Teams page recommended Opus 4.5 for this kind of work: "Opus 4.5 is an incredible model and a great choice for computational biology. The model is excellent at coding, reasoning about biology, and understanding scientific figures." The three strengths named match the student's three tasks: coding for his scripts, reasoning about biology for interpreting results, and understanding scientific figures for the charts. The judgment is that customer's opinion, and it applies to Opus 4.5 specifically.